Downscaling is Claude's default treatment of an image exceeding the model's long-edge limit or its limit on visual tokens (28×28-pixel patches). The image shrinks to the largest size that fits, aspect ratio preserved, which caps token cost. On the standard tier (models other than Claude 4.7 and later), 1920x1080 px becomes 1456x819 px at 1,560 tokens. The high-resolution tier (Claude 4.7 and later) leaves it unresized at 2,691 tokens, and turns 3840x2160 px into 2576x1449 px at 4,784 tokens.